For most masked environment variables, Claude Code's sandbox proxy can send the real value to any host the sandbox allows, unless the entry names specific destinations. Restricting a token to one service means listing its host, which `sandbox.network.allowedDomains` has to permit as well. Port numbers play no part in the match, and IPv6 hosts go in compressed form without brackets, like `"::1"`. In a `sandbox.credentials.envVars` mask entry, this host list is the `injectHosts` field.